**Agents that do not depend on a single sandbox**

An agent's run need not rely on one sandbox lasting from start to finish when its session history is held elsewhere, in the form of an event log, and when a sandbox is started only at the moment a tool requires one. Anthropic attributes all three properties to one design choice: the harness that calls Claude is separate from the sandbox that executes the agent's code in Claude Managed Agents.